Ten tools come with the Claude marketplace plugin that offers attorney access for contract reviews and legal protection. Five of the names begin with `get_`: `get_all_questions`, `get_attorney_availability`, `get_practice_areas`, `get_question_status` and `get_rocketlawyer_legal_options`. Two end in `_consult`: `create_consult` and `submit_consult`. The remaining three are `ask_an_attorney`, `check_entitlement` and `prepare_document_upload`. Together they make up the tool list of the Rocket Lawyer plugin for Claude.